**Prompting the code execution tool for a CSV total**

The code execution tool on the Claude API lets Claude run pandas on a CSV mounted in its sandbox. The Claude Cookbook guide on cost optimization pairs its question with a tight instruction: write one snippet, print only the numeric total, and show none of the data. In Python the text block reads:

```python
QUESTION = "What was the total paid_usd on collision claims with a 2024 loss_date?"
text_block = {
    "type": "text",
    "text": (
        f"{QUESTION} Write a single pandas snippet that reads the mounted CSV, "
        "filters, and prints only the numeric total. Do not preview, describe, "
        "or print any rows or columns of the data itself."
    ),
}
```